**What do I call non-letter keys (arrows, Esc, Page Up) in Claude Code keybindings? And can the mouse wheel be bound?**

Claude Code's `~/.claude/keybindings.json` has a name for each special key, and the mouse wheel is included:

- Escape is `escape` or `esc`.
- Enter is `enter` or `return`.
- Tab is `tab`, and the space bar is `space`.
- The arrow keys are `up`, `down`, `left` and `right`.
- Page Up and Page Down are `pageup` and `pagedown`.
- Home and End are `home` and `end`.
- The delete keys are `backspace` and `delete`.
- Mouse wheel scroll events are `wheelup` and `wheeldown`.

Modifiers attach with `+`, as in `shift+tab`. By default, `wheelup` and `wheeldown` trigger `scroll:lineUp` and `scroll:lineDown` in the `Scroll` context when fullscreen rendering is enabled.